A mobile-banking app team is splitting one large codebase into several repositories and retiring an old vendor's website. Claude, which helps them in Slack, still points at the previous repository, and the release engineer would like the migration script to update Claude's access along with everything else.

That access is defined in a Claude Tag Bundle, a named set of access to the team's tools. The Claude Tag API (beta, Claude Enterprise organizations only) does more than attach a Bundle to a channel or workspace. It also changes the Bundle's contents:

- its instructions
- its GitHub repositories
- its loaded plugins
- its service credentials
- its allowed or blocked domains

For this migration, the script updates the GitHub repositories and adjusts the domains. Making changes takes an Enterprise Admin API key with `write:claude_tag` as well as `read:claude_tag`.